A chief operating officer at a large utility has a budget line to license AI agents and is deciding what else the project plan needs in its first months.

The 2026 State of AI Agents Report advises enterprises to prioritize technical integration and data infrastructure work upfront, "treating AI deployment as a systems challenge, not just a software purchase." Its survey supports the emphasis: 46% of enterprises cited integration with existing systems as a challenge encountered or anticipated, and 40% cited data access or data quality. The report also predicts that organizations in any segment that address the technical and change management dimensions simultaneously will see faster time-to-value than those focused on technology alone. Following that advice, her plan would schedule integration and data work early and run the people side of the change at the same time.